# Troubleshooting: workspace rate limits on the Claude API

These entries cover the beta Set Workspace Rate Limits endpoint, `POST /v1/organizations/workspaces/{workspace_id}/rate_limits/{rate_limit_id}`, which sets or clears a workspace's overrides for one rate-limit group.

## Requests are rejected although the organization has room left

Check whether the workspace has an `input_tokens_per_minute` override. That limiter counts all input tokens, including cache reads (tokens read from the cache). The other input limiter, `input_tokens_per_minute_cache_aware`, leaves cache reads out, and on current models it is usually the type of the organization's input-token limit. A workspace whose requests read mostly from the cache can therefore exhaust its own `input_tokens_per_minute` limit while the organization's limit is not yet reached.

If cache reads should not count against the workspace, clear that override and set the cache-aware type instead. The number below is illustrative:

```json
{
  "limits": [
    {"type": "input_tokens_per_minute", "value": null},
    {"type": "input_tokens_per_minute_cache_aware", "value": 50000}
  ]
}
```

## The call succeeded, but traffic still follows the old limit

Allow for the delay. Changes made through this endpoint take effect within about an hour, so a test run immediately after the update may still meet the previous value.

## The call returns HTTP 403

Inspect `error.details.error_code` in the response body. Set Workspace Rate Limits can return the code `sandbox_egress_restricted`, which comes with status 403. The endpoint can also return the general HTTP errors that any Claude API method may produce, so read the code field instead of inferring the cause from the status alone.